Apache License 2.0 is the license named for the reference agents, vertical plugins, skills and connector files that Anthropic publishes for financial-services work such as investment banking, equity research and private equity. Those files make up the anthropics/financial-services repository on GitHub, titled Claude for Financial Services, which accepts contributions by fork and pull request.